**Old token in the environment, rejected flagged message read**

An outdated token can linger in `ANTHROPIC_AUTH_TOKEN` on a machine that reads flagged messages through the Safety Cases API on Claude Platform. Unset the variable when that is the case, and get a new access token for flagged messages. On any platform, a credential that has been revoked, has expired, or is otherwise invalid needs replacing. The Safety Cases API signals this condition on a message read with a 401 error.